**Working with team notes without copy and paste**

A grant writer keeps budgets, drafts and funder notes as docs in a claude.ai Project. Each time she uses her nonprofit's TypeScript Agent SDK assistant, she pastes those notes in and copies the results back out.

The `Projects` tool (input type `ProjectsInput`) reads and writes the claude.ai Project attached to the session. Its required `method` field selects the operation:

- `project_info` returns project metadata and the doc list.
- `project_read` reads one doc by `path`.
- `project_search` queries the project's knowledge base.
- `project_write` creates or replaces a doc.
- `project_delete` deletes a doc by `path`.

For her work, one call can list the docs and a second can open the one she needs:

```json
{ "method": "project_info" }
```

```json
{ "method": "project_read", "path": "funder-notes.md" }
```